Giving a Model Context Protocol client one efficient way to find, fetch and change filesystem-shaped content, whichever source it comes from, is the mission of a dedicated MCP group. The approach is to bring the Resources primitive in line with general filesystem semantics. The chartered output is one or more proposals on the Extensions Track, called SEPs, written once the group has decided which semantics are a fit for the protocol. The body doing this work is the MCP Filesystems Working Group.